**When is background work really finished?**

An online shop's Claude Managed Agents agent re-indexes the product catalog while merchandisers keep chatting with it. The developer wonders whether the work counts as done once the agent's code has reached its last line, even if an indexing call hasn't returned.

The session uses async tools (beta, on select models), where the agent writes short scripts that call tools and Anthropic's servers run them. Two definitions settle the question. A call is "open" until it has a result. A script is "open" until the server ends it, or until its code has completed and none of its calls is open.

So a script whose code has finished remains open while the indexing call lacks a result, unless the server ends it. No event shows a script, but calls that run emit their usual events, so the developer follows the indexing call through to its result.